Store the ID and read it back: that is how an integration keeps exactly one Claude Platform user profile for each end customer. The profile has to exist before the first request that carries its ID, and onboarding is a common place to create it. Asking the API again is no substitute for storing, since a repeated call adds another profile even when your own customer identifier in `reference_id` is already in use. The non-idempotent endpoint is `POST /v1/user_profiles`.